A designer on a Team plan reads about Claude running several tasks from one conversation and asks the person who manages the company account how to get it.

An Owner has to act first. For the redesigned Claude projects, in beta on Team and Enterprise plans, the control is the Project coordinator setting, named for the main chat in each new project. As that setting rolls out, Owners can turn projects on in Organization settings > Projects.

Once an Owner has done so for the organization, the designer's steps are short. He opens Projects in the sidebar, either on the web or in the Claude desktop or mobile app, and selects New project. Anthropic's Projects documentation covers setup and limits.